**I've been reading the audio recording example in the Zoom plugin's RTMS skill, and it looks to me as if a short dropout, say 300 ms, just isn't padded at all. Have I understood that?**

Yes. In that example from the partner-built Zoom plugin (anthropics/knowledge-work-plugins), silence is inserted for continuous playback only when the gap between the current and previous timestamp reaches 500 ms. Shorter gaps stay unfilled. For a qualifying gap, `client.onAudioData` writes `Math.floor(gap / MS_PER_FRAME)` silent frames of 20 ms each, produced by the `generateSilentFrame` helper, to the output file stream before writing the new buffer:

```javascript
client.onAudioData((buffer, timestamp, metadata) => {
  if (lastTimestamp !== null) {
    const gap = timestamp - lastTimestamp;
    if (gap >= 500) {
      const silentFrames = Math.floor(gap / MS_PER_FRAME);
      for (let i = 0; i < silentFrames; i++) {
        audioStream.write(generateSilentFrame(MS_PER_FRAME));
      }
    }
  }
  lastTimestamp = timestamp;
  audioStream.write(buffer);
});
```